A small publishing house runs its editorial calendar server in containers on one machine and wants editors to query it from Claude. The component that links the machine to Claude never connects, and the developer wants a diagnosis before touching any settings.

On a Docker Compose install of a Claude Enterprise MCP tunnel, the tunnel client's `doctor` command provides it. He runs it from the install's deployment directory and then fixes whichever check fails:

```bash
docker compose exec tunnel-client /tunnel-client doctor --config /etc/tunnel-client/config.yaml
```

That command assumes a running container. If the `tunnel-client` container isn't running, he reads its log and looks up the message among the tunnel client errors:

```bash
docker compose logs tunnel-client
```

The config path here, `/etc/tunnel-client/config.yaml`, differs from the one used on Helm, so a command copied from a Helm install needs adjusting.